**Q: I remember the Zoom plugin's WebSocket example pinging every 30 seconds to keep the socket alive. Do I have that right, and when does it start and stop?**

That interval is correct. In the WebSocket guide of the Zoom plugin (Anthropic's knowledge-work-plugins repository), a `WebSocketManager` class starts its heartbeat, a periodic ping, on the `open` event. Every 30 seconds it calls `ping()` on the socket, but only when `readyState === WebSocket.OPEN`. A `pong` event is logged as confirmation that the connection is alive, and on `close` the class runs `stopHeartbeat()`, which clears the interval.

```javascript
startHeartbeat() {
  // Ping every 30 seconds
  this.pingInterval = setInterval(() => {
    if (this.ws && this.ws.readyState === WebSocket.OPEN) {
      this.ws.ping();
      console.log('Ping sent');
    }
  }, 30000);
}

stopHeartbeat() {
  if (this.pingInterval) {
    clearInterval(this.pingInterval);
    this.pingInterval = null;
  }
}
```